**What happens to requests when the Inference hooks endpoint is unreachable**

If the endpoint that Inference hooks sends prompts and responses to cannot be reached, an organization's requests either go through or get blocked, depending on its configuration. The Claude Compliance API records that choice with the value `fail_closed` for blocking and `fail_open` for allowing. It appears in the `fail_mode` field of the `inference_hooks_config_updated` activity, as this excerpt from `GET /v1/compliance/activities` shows:

```json
{
  "type": "inference_hooks_config_updated",
  "fail_mode": "fail_closed"
}
```